**Briefing: Organization controls for models, prices and sign-in in Claude Code**

Anthropic published a changelog entry on claude.com titled "Organizations can curate Claude Code's model list and show contracted prices." The entry is filed under the IT and admins department, and the account types it lists are Team, Enterprise and API. It describes three changes to Claude Code.

The first change concerns model choice. Developers see the available models under the `/model` command in Claude Code. With a new setting named `modelPicker`, the organization decides which models appear there. The setting holds a set of models that is both ordered and labeled, so the organization curates the contents of the list, its sequence and its labels.

The second change concerns displayed cost. A managed setting named `modelPricing` switches Claude Code's cost figures from list price to the organization's contracted rates, meaning the prices that the organization pays for the models. Three places follow the setting: the `/cost` command, the status line and telemetry.

The third change concerns how developers sign in, and it applies to organizations that don't allow API keys. In such an organization, a developer can now run `/login` and sign in to Claude Code with their Console account. Nobody has to create an API key beforehand.

For an administrator, two of the three items are settings to configure, `modelPicker` and `modelPricing`. The remaining item, Console sign-in through `/login`, is a step that developers carry out themselves.